**Q: My understanding is that the morning-plant-pulse short Operations page never puts more than three decisions in front of you. Is that so, and how does it pick the order?**

That's correct: "Today's decisions" shows three at most. The morning-plant-pulse skill in the Claude for Manufacturing plugin orders them this way:

1. Export failure.
2. The machine decision for the worst asset by downtime month to date.
3. A customer quality hold.
4. Anything else, by what is at stake.

After the decisions, one line names the fixes still waiting and links to the full Operations page. The decision order is also one of the checks that run before the short page is written.